Brainstorming ideas while on the go, getting quick answers to questions, and analyzing real-world scenes and images were the uses that early testers singled out, Anthropic reported on May 1, 2024. The word Anthropic used for the testers' verdict on these tasks was "exceptional." The product they had been testing was Anthropic's newly launched mobile app, the Claude iOS app.